`validate-commit.sh`, the hook script in the example `code-quality` Claude Code plugin from the plugin-structure skill of Anthropic's plugin-dev plugin, builds its list of files to lint from staged changes. It pipes `git diff --name-only --cached` into a `grep` for the `.js`, `.ts` and `.py` extensions, so only staged JavaScript, TypeScript and Python files are checked. An empty list ends the script with a passing message and exit code 0.

```bash
CHANGED_FILES=$(git diff --name-only --cached | grep -E '\.(js|ts|py)$' || true)

if [[ -z "$CHANGED_FILES" ]]; then
  echo '{"systemMessage": "No code files changed. Validation passed."}'
  exit 0
fi
```